Purpose settles which Anthropic organization you should be in when you link a cloud account through the Verification Portal. Applying for a program, or already holding one, points to the organization tied to that program. Sending user profile IDs points to whichever organization creates the user profiles. Should those be two separate organizations with both goals in play, put the question to your Anthropic account team, because you can't move the account afterward on your own.